A sales operations manager is uneasy about letting an assistant touch the live product catalogs his team sends to buyers. His worry is that a loosely worded request might alter or remove a catalog before anyone notices.

The Flipsnack connector for Claude handles three actions with extra care. Updating a collection, replacing its reader permissions and deleting it are all marked as destructive, and because of that marking Claude asks before running them. A collection is the unit in which the connector works with the flipbooks in a Flipsnack account, and reader permissions are the list of people allowed to read a private one.

When the manager asks Claude to change a catalog's title, swap its list of allowed readers or throw out last year's edition, Claude asks him first, and he can confirm or stop the action.